**Keeping a teammate working or a task open**

A Claude Code hook can prevent a teammate from going idle, or hold a task open, in two ways: by exiting with code 2 or by printing JSON that contains `decision: "block"`. The opposite result, an idle teammate, comes from `continue: false`, although that field has no effect on a `TaskUpdate` call. The hook events offering these controls are `TeammateIdle` and `TaskCompleted`.